Anthropic's role in handling data decides which documents are relevant to Claude for Education. When it acts as a data controller while providing Claude services to a university, its collection, use and sharing of personal information are described in Anthropic's Privacy Policy. Where it acts as the data processor for the Claude for Education plan, two documents do not apply: that Privacy Policy and the Anthropic Consumer Terms of Service.